The retention overrides message on the Compliance API local session endpoints is a 503 `overloaded_error`. On the list endpoint it reads:

```text
The local-sessions index cannot currently evaluate retention overrides for this page. Try again later.
```

The retrieve and messages endpoints say `for this session` in place of `for this page`. Either form means that a retention or data-handling setting applying to one or more of the requested sessions could not be evaluated yet. The cause lies in the data and settings of the organization that ran the session, not in load.